Connecting Claude Enterprise members to custom roles is done with groups, which sit at the level of the parent organization (the one that holds a company's linked Claude organizations). Within the Claude Enterprise organization itself, every member carries a single role, for example user, organization owner, or primary owner. That single role is the member's Claude Enterprise organization role.